**The "Unclear" outcome of a fold**

Anthropic's single-agent-loop-kit defines an "Unclear" result for a fold, the change that turns a subagent into a skill and tools in the main agent. A result is unclear when it is worse by a single rep (one repeated run) on a task the fold should not touch, with no cause in the trace. The recommendation in that case is more reps, as "When a result is unclear" in the kit's `SKILL.md` describes. The person makes the final call.